**Q: A teammate deleted a user profile a while ago, which took it off one of our Claude platform Workspaces. I figured I could simply attach a profile to that Workspace again, can't I?**

No. Once an earlier delete of a user profile has removed it from a Workspace, a user profile can't be attached to that Workspace again. The Claude platform Workspaces API reports this situation with the error `user_profile_cleared` and HTTP status 400.

The remedy is to create a new Workspace for the user profile, which is done with the Create Workspace operation:

```
POST /v1/organizations/workspaces
```

The error's `details` is a `UserProfileClearedErrorDetails` object whose `error_code` is `"user_profile_cleared"`.